The `access_token` that the Linked billing code exchange returns belongs to the customer who approved your app. It is a different credential from the token of your operator service account, the account that your back end uses to send Claude API requests as itself. This customer token can bill only that one customer, and it does so for up to 1 hour. Store it as a secret, and treat the `refresh_token` the same way if you received one. Linked billing is in beta under Claude Platform OAuth.